A freelance mobile developer has just been asked to put video meetings inside a client's iPhone app, and she wants a short orientation before reading a full documentation tree. The partner-built Zoom plugin in Anthropic's knowledge-work-plugins GitHub repository has one. This Claude plugin for planning, building and debugging Zoom integrations includes a meeting-sdk skill, and that skill carries a page titled "Meeting SDK (iOS) Pointers" at `partner-built/zoom-plugin/skills/meeting-sdk/references/ios.md`. The page is meant as a quick starting point for questions about the iOS Zoom Meeting SDK, to be read before the deeper iOS references. Its first instruction, under "Start here", sends the reader to the iOS skill file, `../ios/SKILL.md`. She reads the pointers page to get her bearings, then opens that file for the iOS material itself.